**At which stage does a dream look at my `instructions`: the start or the end?**

At every stage. A dream is the research-preview job in Claude Managed Agents that builds a reorganized memory store from an existing store and past sessions, and its optional `instructions` field is applied throughout that pipeline. The field steers what gets synthesized in three ways: which material is read closely, what is merged or dropped, and how the output store is structured.

One string therefore covers reading, merging and layout. A line like "Focus on coding-style preferences; ignore one-off debugging notes." names both what deserves attention and what to leave out. Keep the guidance high-level, because directives aimed at specific lines of the store generally change nothing.